**Finding the Right Tool Group in the Webull Plugin for Claude**

The Webull plugin for Claude comes with a set of named tools, and the wording of each name indicates which group it belongs to. This guide covers three groups: watchlists, crypto and futures.

**If the task concerns a watchlist,** look for the word watchlist in the name. The plugin includes `add_watchlist_instruments`, `create_watchlist` and `delete_watchlist`. These three begin with add, create and delete, whereas every crypto and futures tool below begins with get. Managing watchlists from within the chat is one of the things the plugin lets a user do.

**If the task concerns crypto,** the prefix to find is `get_crypto_`. Three tools carry it: `get_crypto_bars`, `get_crypto_instruments` and `get_crypto_snapshot`.

**If the task concerns futures,** the prefix is `get_futures_`. The plugin includes `get_futures_bars`, `get_futures_depth`, `get_futures_footprint` and `get_futures_instruments`. Futures data is among the subjects a user can ask about in conversation, alongside options data.

**If the word instruments is the only clue,** check the rest of the name, because that word turns up in each of the three groups. It appears in `add_watchlist_instruments` for watchlists, in `get_crypto_instruments` for crypto and in `get_futures_instruments` for futures.

**If the word bars is the clue,** both the crypto and futures groups have a match, in `get_crypto_bars` and `get_futures_bars`, so the market named in the middle of the tool name tells them apart.